**Q: Our prompts are big, traffic comes in bursts, and some chats run long with lots of images. What can we do on the input side so the Claude API starts replying sooner?**

Four input-side levers reduce time to first token, the delay before any response shows up. Start by sending fewer input tokens on each call. Next, cache the static prefix with prompt caching so the same content isn't reprocessed every time. For bursty traffic, pre-warm that cache. On long or image-heavy conversations, use message threads, which avoid resending the conversation. Test each change against an eval of your own tasks, since the best levers depend on the use case.